**Matching an answer to the lookup that asked for it**

Hannah's travel server lets the client's model request weather lookups. Her code returns each answer with a field named `id`, and she suspects that the pairing is wrong.

This is tool use inside Model Context Protocol (MCP) Sampling, the feature by which servers request generations through the client. The model's tool use block has `id`, `name` and `input`. The tool result block points back to that id with `toolUseId` and holds a `content` array:

```json
{ "type": "tool_use", "id": "call_abc123", "name": "get_weather", "input": { "city": "Paris" } }
```

```json
{
  "type": "tool_result",
  "toolUseId": "call_abc123",
  "content": [{ "type": "text", "text": "Weather in Paris: 18°C, partly cloudy" }]
}
```

Hannah renames her field to `toolUseId`. Tool-enabled requests may go only to clients that declared the `sampling.tools` capability. Sampling is deprecated as of protocol version `2026-07-28`; new implementations should not adopt it, and existing ones should migrate to provider APIs.